Claude can use an outside service through a connector, and a plugin can bring connectors along with its skills. In Claude Science, which is a collection of plugins, some of them list four such connectors. The connector for ClinicalTrials.gov is called Clinical Trials, and the remaining three are named PubMed, bioRxiv, and ChEMBL.